After moving from the old Claude Science desktop app to Claude Science in Claude, you will find that a connection to NVIDIA BioNeMo NIM was not carried across, because those connections don't transfer. The place to look is the Claude Directory, which has a new NVIDIA BioNeMo NIM plugin.